Clay, an AI-powered sales outreach platform, used Claude in its own operations as well as in its product. According to Anthropic's case study, Clay saved hundreds of hours by pairing Claude with Claygent, its AI research agent, to automatically gather 10-K URLs, LinkedIn profile summaries and contact research on podcasts, events and panels. Clay also used Claude to categorize and tag feedback for product analysis.